**Q: After editing a tool result in the TypeScript runner, I have to call `pushMessages` to get my version into the history, right?**

No. In the Claude API TypeScript SDK's beta tool runner, which automates the tool-call loop, you change the result in place and skip `pushMessages`. The runner holds a cached tool response and appends it for you, with your mutations, along with the assistant message.

```typescript
for await (const message of runner) {
  const toolResultMessage =
    message.stop_reason === "tool_use" ? await runner.generateToolResponse() : null;

  if (toolResultMessage && typeof toolResultMessage.content !== "string") {
    for (const block of toolResultMessage.content) {
      if (block.type === "tool_result") {
        block.cache_control = { type: "ephemeral" };
      }
    }
  }
}
```

Here `runner` comes from `client.beta.messages.toolRunner`. Call `generateToolResponse()` when the stop reason is `"tool_use"`, and rule out string content before iterating over blocks. This example adds `cache_control` for prompt caching.